A solar-panel installer's quoting agent runs its calculations on a company server, and the developer's habit is to copy one `.env` file to every machine. That file contains `ANTHROPIC_API_KEY`.

In a Claude Managed Agents self-hosted environment (`config.type: "self_hosted"`), that habit is risky. The worker host is where the agent's bash commands, file operations and code execute, so setting `ANTHROPIC_API_KEY` there exposes an organization-scoped credential to the agent's tool calls.

She should split the file. The worker polls for work with the environment key, `ANTHROPIC_ENVIRONMENT_KEY`, which is generated in the Console on the environment page. The API key goes on a different machine, and control-plane calls that require it, such as the work-queue `stats` and `stop` calls (beta header `managed-agents-2026-04-01`), are made from there, outside the worker host.